**Q: Quick outline, please: how does the data get from pandas into MongoDB in the Claude Cookbook's RAG example?**

The March 2024 Claude and MongoDB tutorial ingests data in four operations:

1. Connect to the database and collection.
2. Clear the collection of any existing records.
3. Convert the pandas DataFrame into dictionaries.
4. Ingest the dictionaries into MongoDB with a batch operation.

With `collection` as the connected PyMongo collection and `combined_df` as the DataFrame of articles, the last three look like this in Python:

```python
collection.delete_many({})
combined_df_json = combined_df.to_dict(orient="records")
collection.insert_many(combined_df_json)
```

The `delete_many({})` call removes existing records so that the demo starts with a fresh collection.